**Which of Anthropic's sales articles to read, by the question you have**

Anthropic's collection of Claude sales articles on claude.com includes a rollout guide for revenue leaders and accounts from people on its own sales team. The right starting point depends on what you need to learn.

*You lead revenue and have to bring Claude to a whole sales organization.* Start with the guide "Building an AI-native revenue organization." It is written for revenue leaders and covers three things: the setup decisions, a rollout plan in three phases, and a framework for measuring ROI (return on investment).

*You manage a large territory and want to see one leader's routine.* Read "How an Anthropic sales leader uses Claude Cowork to run a 4,000-account book." In it Travis Bryant, Anthropic's Head of US Mid-Market GTM (go-to-market), walks through preparing customer briefs and pulling weekly forecasts with Claude Cowork. He also describes scoring 4,000 accounts overnight, a territory scoring job that once cost cross-functional teams hundreds of hours.

*You work in business development.* Read "How Anthropic's business development team uses Claude to run inbound and outbound at scale." John Albert, a business development rep at Anthropic, explains that his team has Claude research account books (the sets of accounts that reps cover) and draft replies to customers. The team also uses it for ad-hoc requests, which used to wait in line behind data teams.

The guide addresses an organization-wide rollout, while the Bryant and Albert pieces report how one leader and one team at Anthropic describe their own use.